**Fixing `message._content()` calls after the Java v2 to v3 upgrade (Claude API)**

Calling an underscore-prefixed accessor straight on a `MessageParam` no longer works in Java SDK v3. The affected methods are `_role()`, `_content()`, and `_additionalProperties()`, which moved when the message type became a union with one class per role. Insert a step that yields the role's class, matched to the message you hold:

```java
// Before
message._additionalProperties();

// After, for an assistant message
message.asAssistant()._additionalProperties();
```

A user message goes through `asUser()`, and a system message through `asSystem()`.